An estimator worries that once the shop's new job-costing system is connected, every quoting and reporting tool in the plugin will need rework to understand its column names. The custom-connector skill in Anthropic's Claude for Manufacturing plugin addresses this with a field mapping document. It maps the new system onto the plugin's consolidated dataset schema, defined in `shared/contracts/consolidated-dataset.md`, so that no downstream skill has to change to read data from the newly connected system. The skill's reasoning is that "a connector that returns data in its own shape has moved the problem, not solved it." There is a limit: where the schema has no home for a field, the skill tells Claude to say so and stop. Either the contract gains the field with a version bump, or the field stays out.